`claude --from-pr` is a Claude Code command-line option that takes a pull request number. It opens the session picker and shows only the sessions linked to that pull request.

```bash
claude --from-pr 1234
```

The `1234` is a placeholder for the real PR number. A second way to locate the same session is to open the `/resume` picker and paste the pull request's URL into its search.